**I'm fairly new to GitHub and not sure how this works. If I saw somebody being mistreated in the Claude for Financial Advisors repository, who would I tell, and would it stay private?**

The Code of Conduct in anthropics/claude-for-financial-advisors, Anthropic's repository for that plugin, gives two routes to anyone who experiences or witnesses unacceptable behavior. You can contact a project maintainer directly through GitHub. Alternatively, you can open an issue if the report does not need to be private. On privacy, the Code promises that reports "will be reviewed and treated as confidentially as the reporting channel allows," so confidentiality depends on the route you pick. The repository's README separately states that the project is not actively maintained or monitored and that issues may not receive a response.